A cautious engineering manager changes the ticket agent so it must ask permission before running commands. Now the team gets half-written comments and no way to say yes.

The Linear × Claude Managed Agents bridge quickstart (anthropics/claude-quickstarts) has no approval surface, which is why `agents/linear-assistant.md` sets this on the toolset:

```
permission_policy: {type: always_allow}
```

A tool set to `always_ask` idles the session while it waits for a confirmation. That idle fires Anthropic's webhook, and the bridge posts whatever partial text exists at that moment.

Approvals can be built. The quickstart's skill.md points to Linear's `elicitation` activity combined with `user.tool_confirmation`. Once such a flow is added, the risky tools should be switched back to `always_ask`.